The plan for a ski-resort snow-report digest is simple: let the history shrink just before it crosses 100,000 tokens, where Claude Haiku 5.5 switches to long context prices. The open question is how much margin to leave.

With compaction at a token threshold on the Messages API, the trigger is not a ceiling. The summary that replaces older history is written from a prompt that has already reached the trigger, so that prompt overshoots. Anthropic measured the overshoot on Claude Haiku 5.5 on October 21, 2026, using 10,000-token user turns: the triggering prompt plus 44 added tokens ran up to 7,269 tokens past the trigger. A 90,000-token trigger therefore peaked at 97,269 tokens. The digest's developer should set the trigger below 100,000 with room to spare and check the largest prompt in the `usage` fields, since the measured figure comes from turns of that size.